Two different questions about running code have two different homes in the `anthropic_models` data source of the Anthropic Terraform provider. Whether a model supports the code execution tool at all is answered by `server_tools.code_execution`. Whether the code it runs there can go on to call other tools in the same request is answered by `capabilities.code_execution`. Programmatic tool calling is one case of that second ability, and dynamic filtering for web search and web fetch is another.